**Overlapping mount paths (Managed Agents on Amazon Bedrock, beta)**

Giving an `s3_mount` or `s3_object` a `mount_path` that equals, contains, or sits inside one of the sandbox's existing mounts produces an error that no retry will fix. The ways out are changing the sandbox or starting a new session that uses a different path. Storage reserved for a single session, AgentCore session storage for example, can have an `s3_object` beneath it without causing this problem. Managed Agents on Amazon Bedrock reports the overlap as `mount_path_conflict_error`, always with an `exhausted` `retry_status`.